**Q: I've written firmware and designed boards for years, so I'm curious. My understanding is that the zero-employee music company in the Code with Claude session used Claude for hardware and business work too, not only for code. Have I got that right?**

Yes. The description of the Code with Claude session "I built an entire music tech company with Claude" lists Claude as being used across five areas at the zero-employee Estonian company. Three are programming languages: C++, Swift and Elixir. The fourth is PCB design, that is, the design of printed circuit boards. The fifth is go-to-market, the work of bringing a product to customers. In the listing's own wording, it is "Claude across C++, Swift, Elixir, PCB design, go-to-market."